**Decision Guide: Which List Workspaces Parameter to Use**

The Claude API's List Workspaces endpoint, `GET /v1/organizations/workspaces` in the beta organization API, has two filters that narrow results and two flags that widen them. The right one depends on what you already know and what you want to see.

| Situation | Parameter | Limit or default |
|---|---|---|
| You hold specific Workspace IDs | `ids[]` | At most 100 IDs |
| You hold user profile IDs (`uprof_...`) | `user_profile_ids[]` | At most 10 IDs |
| You need archived Workspaces | `include_archived=true` | Defaults to `false` |
| You need the default Workspace | `include_default=true` | Defaults to `false` |

**If you know the Workspaces by ID,** send them in `ids[]`. Naming an ID does not override the two flags. An archived Workspace stays out unless `include_archived` is `true`, and the organization's default Workspace stays out unless `include_default` is `true`. Any ID that belongs to a Workspace the caller can't list is dropped from the results, so the response can hold fewer items than you requested.

**If you start from user profiles,** use `user_profile_ids[]`. A Workspace matches when one of the listed profiles is attached to it. This filter restricts paging: the `before_id` cursor, which normally fetches the previous page, isn't accepted, so move forward with `after_id`.

**If you want a full inventory,** skip both filters and set both flags to `true`. A request with no parameters omits archived Workspaces and the default Workspace.

**If your list is too long,** split it across requests. For example, 250 Workspace IDs need three `ids[]` calls, and 25 profile IDs need three `user_profile_ids[]` calls.